In the middle of an investigation for one client, a lawyer takes a call from a new client and opens a file for it right away. He plans to return to the investigation and wants to know whether Claude has now moved on to the new engagement. It should not have. In the employment-legal plugin of Anthropic's claude-for-legal repository, `/employment-legal:matter-workspace new <slug>` finishes its intake interview and then writes `matter.md` from a template, seeds `history.md` with a single "Opened" entry and creates an empty `notes.md`. The skill tells Claude not to auto-switch to the new matter. Claude is instead to ask: "Want to switch to `<slug>` now? (`/employment-legal:matter-workspace switch <slug>`)", where the slug is the new matter's short name. Until he switches, the investigation remains the active matter.